A month's notice went out on March 30, 2026 to developers sending more than 200k tokens to Claude Sonnet 4 or Claude Sonnet 4.5: past April 30, 2026, such requests would fail with an error. To keep long inputs working, they were told to move to Claude Sonnet 4.6 or Claude Opus 4.6, which supported the full 1M tokens at standard pricing without a beta header. What was ending was the 1M token context window beta, still active on the older pair as of March 13, 2026, and its header, `context-1m-2025-08-07`, which those models would then ignore.